Swapping `opus` for `sonnet` in https://www.anthropic.com/claude-opus-5-5-system-card produces something other than the listed address of the document about Claude Sonnet 5.5. That listed address is https://www.anthropic.com/document/claude-sonnet-5-5-system-card, where `/document/` comes before the name. The link without the segment belongs to the Claude Opus 5.5 System Card, while the link with it belongs to the Claude Sonnet 5.5 System Card, a separate document.